Store managers type questions into a retail dashboard, and an agent on the Claude API writes a database query, runs it, reads any error and tries again. Finance has vetoed the pricier of two Claude models on sticker price alone, and the developer wonders whether to contest that.

There are grounds to. A model with a higher sticker price can be the cheaper option when it finishes the job in fewer turns, because the unit that matters is cost per completed task. Whether that happens for this dashboard has to be measured. The developer runs the same set of manager questions through both models and records, for each one, the turns taken, the total billed and whether the final query was correct. Cost and quality are then read together: total spend divided by correctly answered questions gives the figure to bring to finance.